Before cleaning up a warehouse-robotics log analyzer, a developer needs search terms that catch every kind of Claude secret its agents use. The agents run in `limited` cloud sandboxes on Claude Managed Agents (beta), where the Claude API rejects some calls from sandbox code.

Eight strings cover three credential groups:

```bash
# API keys and Claude Code routine tokens
grep -rnE 'ANTHROPIC_API_KEY|sk-ant-|claude_code/routines' .
# Claude API access tokens
grep -rnE 'ANTHROPIC_AUTH_TOKEN|ANTHROPIC_PROFILE|fdrl_' .
# Self-hosted worker credentials
grep -rnE 'ANTHROPIC_ENVIRONMENT_KEY|ANTHROPIC_WORK_SECRET' .
```

One directory isn't enough. The same strings should be searched for in all the files, repositories, agent prompts and deployments that the sessions use. The developer also needs to look through the vault credentials for API keys from any Claude organization, and then trace the sandbox code that calls the Claude API with each key found.